**Q: How do I define an agent in a Cowork plugin, and can I stop it from using every tool?**

According to the create-cowork-plugin component schemas in anthropics/knowledge-work-plugins, a plugin agent is a Markdown file with YAML frontmatter, stored at `agents/agent-name.md`. Four frontmatter fields are required: `name`, `description`, `model` and `color`. The `description` states the triggering conditions and includes `<example>` blocks. To limit tool access, add the optional `tools` field, an array that restricts the agent to specific tools. The sample `code-reviewer` agent ends its frontmatter with these lines, which confine it to Read, Grep and Glob:

```yaml
model: inherit
color: blue
tools: ["Read", "Grep", "Glob"]
```